On an older office workstation, Fatima runs `agent.py` from Anthropic's Agent SDK workshop (anthropics/agent-sdk-workshop) without having edited a line, and Python answers with "SyntaxError". She starts hunting for a typo that she never made.

The probable cause is the interpreter. The Python Claude Agent SDK uses the `X | Y` union syntax, which needs Python 3.10 or newer, so a "SyntaxError" at this point probably means that she is on Python 3.9 or older. One command shows the version:

```bash
python --version
```

If the machine has several Python versions installed, plain `python` may be the old one. In that case Fatima should call a newer interpreter explicitly by name, such as `python3.10` or `python3.11`.